**Append-only form: the destination for deliberate edits**

An append-only form achieves what a history edit was meant to achieve by adding to the conversation rather than rewriting what was sent. It matters on Claude API models with preserved thinking, such as Claude Fable 5.1 and Opus 5.5+, where a rewrite invalidates later `thinking` blocks. Deliberate edits are recast this way, in the shapes that Anthropic's own agent products use. Accidental edits need no replacement and are simply removed from the request-building code.